A company sells a writing assistant to customers on several clouds. Sessions grow long, and the developer wants to summarize older turns while keeping the model's reasoning in recent turns valid. The question is whether one design can serve every deployment.

On-demand compaction (beta `compact-2026-09-04`) fits. It returns a signed `compaction` block summarizing the messages sent, and it has an append-only form in which thinking in the kept turns stays valid under preserved thinking. That form exists on five platforms: the Claude API, Claude Platform on AWS, Google Cloud Vertex AI, Microsoft Foundry and Claude in Amazon Bedrock (`bedrock-mantle`).

Models differ by platform, so each deployment's model needs its own check. The Availability section of `https://platform.claude.com/docs/en/build-with-claude/compaction-thinking-blocks` names the form's models and platforms. Send the beta header on the compaction request and on every request that carries the block.